**Emptying `SUBAGENTS` in 00-warmup**

`SUBAGENTS` holds the sub-agents picked for the company-briefing agent in the `00-warmup` breakout of Anthropic's agent-sdk-workshop repository. Emptying it is the third suggested experiment, and it follows the step in which `"memory"` is removed from `TOOL_CATEGORIES`. After you empty it and re-run the breakout, the agent is meant to behave like Stage 1 of the workshop's guided demo.

```bash
./workshop breakout 00-warmup
```